**Q: I'm new to all this. Can I use one AI tool with the same settings for everything in my business?**

Claude Academy's AI Fluency for Small Businesses course advises matching the tool to the task instead. The rule it gives is that higher-sensitivity data needs stricter privacy settings. One reason is that some AI tools use your inputs to train future models, so their data handling policies matter.

Picking the right tool is part of what the course calls Delegation, the upfront decision about the right task, tool and data to bring to AI. Consider how sensitive the information for a given task is, then choose a tool and privacy settings strict enough for it.